Geekbot, as its Claude marketplace listing describes it, is an assistant for Slack and Microsoft Teams aimed at remote and hybrid teams. The listing says it helps those teams automate standups, daily updates, team check-ins and status reports, as well as any kind of poll or survey. Employee feedback, developer pulse and leadership trust are the survey examples it gives.